The phrase "every executed contract" in the contract to ledger prompt tells Claude Cowork to treat the folder's contracts as one batch. Claude works through the whole batch in a single pass, extracting ASC 606 fields from each signed agreement. As a result, the rev-rec (revenue recognition) intake sheet covers the week's contracts instead of being built one PDF at a time.